Fiverr's MCP, an integration in the Claude marketplace for finding and hiring freelancers, makes three activities available to everyone: browsing, evaluating talents, and talking to Mira, who is Fiverr's AI headhunter. One step is treated differently. Submitting a brief through Mira may require signing in to a Fiverr account, according to the listing on claude.com.